# Questions and answers: preparing an Opus workload for Claude Fable 5.2

**How much request code changes when leaving Claude Opus 5.5?**
The model ID goes from `claude-opus-5-5` to `claude-fable-5-2`. Messages API usage and tool use patterns are common to both. Adaptive thinking, where the model decides when and how much to think, is always on for each, and each returns a 400 error if tool choice is forced.

**We run Claude Opus 5.6. Is the work different?**
Most of it is the same, with `claude-opus-5-6` as the outgoing ID, because its prices, rate limits and default effort equal those of Claude Opus 5.5. One task drops away: code that passes the prefix check on Claude Opus 5.6 doesn't have to be tested again. Claude Fable 5.2 watches for identical edits to earlier turns.

**Can an organization setting block the model entirely?**
Yes. Claude Fable 5.2 depends on 30-day data retention. Under a legacy zero data retention (Legacy ZDR) arrangement it is unavailable unless Anthropic expressly authorizes it, and each Claude API request comes back as a 400 `invalid_request_error`. Before switching, enable 30-day retention for a workspace or contact your Anthropic account team.

**What if the organization uses customer-managed encryption keys (CMEK)?**
Structured outputs work there on Claude Opus 5.5 but not on Claude Fable 5.2. Requests that move must lose `strict: true` and `output_config.format`, and your own code takes over validating the output.

**Is fast mode offered outside the Claude API?**
For Claude Fable 5.2, both the Anthropic managed and Google managed forms of Claude Models on Google Cloud accept `speed: "fast"`, with Google Cloud pricing the Google managed one. Microsoft Foundry supports it on deployments hosted on Anthropic: target a `claude-fable-5-2-fast` deployment and leave `speed` out.